An agent that Hye-jin built for a gym chain learns useful things as it works, such as which policies exist in the help articles and which team handles what. She needs shorter conversations but does not want the agent repeating searches that came up empty.

Automatic context compaction fits here. The `compaction_control` parameter of the Anthropic Python SDK (0.74.1 or later) swaps the history for a Claude-written summary once tokens exceed a threshold. In the November 24, 2025 Claude Cookbook demo, the summaries held lessons as well as progress. The second one recorded knowledge base facts (password reset links expire in 1 hour), gaps (no shipping information found), routing patterns (billing-team for billing and payment inquiries) and the remaining work (TICKET-5, at step 3 of 7).

On Opus 4.6, Anthropic recommends server-side compaction over this SDK method.